Docker Compose installs of a Claude Enterprise MCP tunnel keep the connect token in `data/connect-token`. When an ID correction calls for a token from the correct tunnel, this command writes it, run from the deployment directory:

```bash
(
  sudo -v && printf 'Connect token: ' && read -rs TOKEN; echo
  [ -n "$TOKEN" ] && printf %s "$TOKEN" |
    sudo install -m 0400 -o 65532 -g 65532 /dev/stdin data/connect-token &&
    sudo ls -l data/connect-token
)
```

The token was saved if the listing shows the current time and a size above zero. An added host waits until a later step calls for it. For research preview tunnels, release 3.0.0 or later is required.